Gerhard, finance controller at a manufacturing company, has agreed a ceiling on what the organization spends on Claude. His worry is timing: he would like warning while there is still room left, not news after the ceiling has been reached.

Spend alerts in Claude Enterprise cover this. Admins are notified at two points, when spending reaches 75% of an organization spend limit and again at 90%. As an admin, Gerhard gets the first notice with a quarter of the limit remaining and the second with a tenth remaining. The 90% notice appears in Admin Notifications under the Updates tab as an "Approaching spend limit" message, with Dismiss and Manage options. These thresholds apply to admins; users on Claude Enterprise are notified in the app at 75% and 95% instead.